**Claude Code Channels**

Channels are a Claude Code feature in which pushed events trigger the work. The events come from a chat app like Telegram or Discord, or from your own server, and Claude runs on your machine in the CLI. Setup means installing a channel plugin or building your own. Among the ways Claude Code works when you're not at your terminal, Channels are best for reacting to external events like CI failures or chat messages.